**Q: Give me the checklist. What makes a resuming request pay for a fresh cache write instead of reusing the cached prompt?**

For Resumable Messages (beta) with prompt caching, check two general causes.

First, expiry. A 5-minute cache can expire while a long response is being generated. The resuming request, which continues the paused turn, then writes the prompt to the cache again.

Second, prompt growth. Earlier output makes the prompt longer, and it can leave the last cache write outside prompt caching's lookback window, which causes another write.

One platform adds its own triggers: on Claude Models on Google Cloud (Google managed), the order of a request's JSON fields or a change to `max_tokens` can also cause another cache write.